Whose machines do the work when Claude calls a function through the Claude API? There are two possible answers, and they mark the primary difference among tools. If the operation executes in the application that the developer built, the tool is a client tool; `bash` and developer-written functions belong here. If the operation executes on infrastructure that Anthropic operates, the tool is a server tool; `web_fetch` and `code_execution` are examples.